`find_standard_statement` is the Learning Commons Knowledge Graph tool that the `k12-lesson-differentiation` skill, from Anthropic's k12-teacher-skills repository, has Claude call to resolve a Social Studies standard. The call passes `academicSubject="Social Studies"` and `jurisdiction="<state>"`, where the jurisdiction is the U.S. state. When the lesson being adapted names a standard code, Claude is told to search by that code:

```
find_standard_statement(code=<code>, academicSubject="Social Studies", jurisdiction="<state>")
```

Supplying the state is mandatory for this subject, since the graph's `Multi-State` jurisdiction carries no Social Studies standards.